**Am I right that the claude-for-manufacturing downtime record is basically an MES export row with some diagnosis info added on?**

Yes. The downtime record contract describes itself as the shape of the MES (manufacturing execution system) downtime export plus diagnosis fields, and it says that it is "deliberately not a richer object." The fields fall into two groups. The stoppage fields, such as `asset_id`, `started_at` and `reason_code`, are identical to an export row. The diagnosis fields, such as `leading_cause`, `safety_flagged` and `diagnosis_state`, are additive only. This lets a record emitted by the `breakdown-diagnosis` skill join the downtime log that `daily-production-report` already builds from the MES or historian export, with no transformation in between.